A freelance bookkeeper named Inès deployed an invoice-sorting agent through Terraform months ago. Early on she fixed a specific release of the agent in her configuration. Now she wonders whether deleting that line will move the deployment up to the newest release.

It will not. In the `anthropic_beta_deployment` resource of the Anthropic Terraform provider, `agent.agent.version` sets which agent version to deploy:

```terraform
agent = { agent = { id = "agent_011CZkYpogX7uDKUyvBTophP", version = 2 } }
```

Removing `version` keeps the current version, so Inès's deployment would stay on version 2. When `version` is omitted, the deployment pins the latest version at just two moments: when the deployment is created, and when `id` changes. If she wants a different release of the same agent, she writes that number into `version` and applies the change.